# Questions from Team and Enterprise members waiting for Claude Science in Claude

**Who turns Claude Science on for my organization?**
An admin does, at claude.ai/admin-settings/claude-science, once Claude Science (beta) is available for the organization. Members who see **Request access** at claude.ai/science can select it to ask.

**We're still waiting for access. Can I move anything now?**
Possibly. If your admin allows it, you may be able to add your standalone Claude Science app work at claude.ai/move-claude-science in the meantime.

**Must I download my work before moving it?**
No. Downloading is for people who can't add their work at that page or who want personal copies, for example of older file versions. The download steps work only with access to the standalone app.

**When do skills and Specialists need saving by hand?**
They don't come over for organizations with HIPAA compliance enabled, or when an admin blocks custom skills, so download or copy them in those cases.

**How do I save a custom skill?**
In the standalone app, go to **Settings > Skills**, select the skill, and pick **Download skill** from its menu, one skill at a time. Skills marked **Draft** can't be downloaded, but their folders can be copied from the **skills** folder inside the **orgs** folder.

**How do I save a Specialist?**
Under **Settings > Specialists** in the standalone app, select each one, copy its **Instructions**, and note its description, skills, and connectors.

**Can I clean up the app's data while I wait?**
Keep your Claude Science folder, `.claude-science` or any other data location you chose. It lets you add your work when your organization allows that, even after app access ends. For organizations with HIPAA compliance enabled, adding work isn't possible after March 31, 2027.